Usage bundles on individual Claude plans have a monthly purchase limit. A Pro, Max, or Ultra subscriber can buy up to $2000 worth of discounted bundles per month. Bundles are usage credits bought in advance at up to 30% off, and the limit is measured in bundle value. Any usage beyond the $2000 limit is billed at standard rates.